**Q: I installed Claude for Desktop ages ago and just pasted my MCP server into the config while the app was open. Is that enough to start testing?**

Two steps remain. First, make sure that Claude for Desktop is updated to the latest version. Anyone who doesn't have the app can install the latest version from https://claude.ai/download.

Second, after adding a Model Context Protocol (MCP) server under the `mcpServers` key of `claude_desktop_config.json`, save the file and restart Claude for Desktop.

Once it is running again, ask something that should call your server's tools. With the example weather server, try "What's the weather in Sacramento?" or "What are the active weather alerts in Texas?" That server uses the US National Weather Service, so its queries work only for US locations.